Amara maintains an in-house wrapper library at a fintech startup and is adding a function that fetches details for one Claude key. She needs to decide what arguments the function signature should accept.

The underlying call is Retrieve API Key in Anthropic's Admin API, and its inputs are few. There is one path parameter, `api_key_id`, a string holding the ID of the API key, which fills the last segment of `GET /v1/organizations/api_keys/{api_key_id}`. There is also one optional header, `anthropic-version`, which is a string. Her function therefore takes a key ID and an optional version string. A request with both looks like this:

```bash
curl https://api.anthropic.com/v1/organizations/api_keys/$API_KEY_ID \
    -H 'anthropic-version: 2026-10-21' \
    -H "Authorization: Bearer $ANTHROPIC_API_KEY"
```

The credential passed in the `Authorization` header must be an Admin API key, because the endpoint requires one.